**What's the difference between the three content_block events?**

*Start, delta, stop. Which one has the text?*

The delta has it. A content block is one piece of a reply, for example a text block or a `tool_use` block. In a Claude API stream, `content_block_start` fires when a new block begins, `content_block_delta` brings an incremental update for each token or chunk, and `content_block_stop` fires when that block finishes.

In the Python SDK:

```python
with client.messages.stream(
    model="claude-opus-5-6",
    max_tokens=64000,
    messages=[{"role": "user", "content": "Analyze this problem"}]
) as stream:
    for event in stream:
        if event.type == "content_block_start":
            if event.content_block.type == "text":
                print("\n[Response:]")
        elif event.type == "content_block_delta":
            if event.delta.type == "text_delta":
                print(event.delta.text, end="", flush=True)
```

The start event reveals the block's type, and the deltas fill in its content.